**If I edit our `CLAUDE.md`, does that only affect my team's Slack channel? And is it admin-only?**

Neither is the case. The files Claude Tag loads from a cloned repository, namely `CLAUDE.md`, `.claude/CLAUDE.md`, `.claude/rules/*.md`, and the skills in `.claude/skills/`, can be edited by anyone who has write access to that repository. Their reach follows the repository, not the channel: every session working in that repository gets them, whichever Slack channel it was started from. If several channels have been granted the same repository, the guidance you add for your own team applies to their sessions as well.